Contacting your Anthropic account team is the right reply to one kind of message in the beta Safety Cases API (part of the Compliance API), and responding to the Safety Case is the right reply to another. To choose, read `kind.type` on the message, which is called a Safety Notice. When Anthropic wants a response to a Safety Case, the value is `response_requested`. When Anthropic has a question, to be answered through the account team, the value is `question`.